Retrieval Augmented Generation (RAG) sends Claude only selected chunks (smaller pieces) of a document, and those chunks might not hold all the context Claude needs. With a financial report, including only the "Risk Factors" section can leave out the "Strategy Outlook" section, which explains how the company plans to handle those risks. Claude would then see the risks without the company's planned response.